**`~/.config/Claude-3p` must allow programs to run**

`~/.config/Claude-3p` is a folder from which programs must be allowed to run when Claude Desktop on third-party (3P) is installed on Linux from the offline package. If the folder is on a file system that's mounted with the `noexec` option, sessions can't start. The app responds by telling the user to reinstall Claude, but reinstalling doesn't help. Check the mount options on each device as part of the storage check.